**Can every entry in `tools` be deferred? I want Claude to start with an empty toolbox and get tools only when needed.**

No. A Claude API request that uses `defer_loading: true` has to declare at least one tool that isn't deferred. Otherwise it can get a 400 error that names `defer_loading`.

The setting keeps a tool out of Claude's context until a message or tool search result refers to it. Pick one tool to leave undeferred, such as a `read_file` tool the agent needs from the start, and defer the rest. Decide this before the first request: on models with preserved thinking, turning `defer_loading` on or off later counts as changing `tools`, which can make the thinking in a running conversation invalid.